**A customer typed "see example.com/docs" with no scheme. Will Managed Agents treat that as a fetchable address, or do I need to normalize it first?**

Adding `https://` is not a requirement. Claude Managed Agents (beta) lets `web_fetch` open only URLs that have already appeared in the session, and a URL can satisfy that rule even when the scheme is missing, as in `example.com/docs`. The case that causes trouble is a link whose visible text is words rather than an address, such as "Contact support." `web_fetch` cannot always open that kind of link. When the agent must reach the page behind such a link and the URL hasn't appeared elsewhere in the session, send the actual URL in a user message.